An unfamiliar credential appears in the settings for a podcast network's link between Claude and its episode archive. The engineer finds no machine using it, and every administrator denies creating it.

A Claude Enterprise MCP tunnel check has a precise test: a certificate or token is unknown when no cluster or host uses it and no Owner recognizes it. This one qualifies, so the Owner revokes it.

One exception applies to certificates. If the check finds that a running proxy might still serve an extra certificate authority (CA) whose fingerprint was never recorded, such as after a failed replacement, the Owner revokes no certificate and contacts the Anthropic account team.

Revoked or not, the network follows the response to a compromised MCP tunnel, which archives and replaces the tunnel. Archiving is permanent, and connectors are added again with new URLs.